Telling Claude "My web hosting bill is always software" sets a rule for categorizing that vendor in QuickBooks. One caution applies: once a user approves a rule that adds transactions automatically, later matches go in with no further request for approval. Vendor rules are a feature of Intuit QuickBooks in Claude, the same plugin that clears a backlog by categorizing transactions, matching them with invoices and bills, and reconciling accounts to bank statements. It is offered in the United States, with some features tied to the QuickBooks plan.